`pc.create_index` creates a Pinecone index from a name, a dimension, a metric and a deployment spec. The Claude Cookbook tutorial "Claude RAG agents with LangChain v1" (March 14, 2024, Python, pinecone-client 3.1.0) calls it for an index named "claude-3-rag", and only when that name is missing from the existing indexes. `pc` is the Pinecone client, `vec[0]` is a sample Voyage AI `voyage-2` embedding, and `spec` is a `ServerlessSpec` giving cloud and region.

```python
index_name = "claude-3-rag"
if index_name not in pc.list_indexes().names():
    pc.create_index(
        index_name,
        dimension=len(vec[0]),
        metric="dotproduct",
        spec=spec,
    )
```